The next message is what gets a stopped session going again in Claude Managed Agents once its paused agent has been resumed. Resuming also lifts the block on new sessions, without restoring the sandboxes ended by the pause. An agent may not stay resumed, however: the following risk detection check can pause it again. That possibility applies when automatic pause is on.